**Decision guide: which part of AI Fluency for Scientists (beta) matches your need?**

The Claude Academy course AI Fluency for Scientists (beta) is divided into titled parts, each ending in a concrete result. These five situations each point to one of them.

**You have not yet given an AI any of your work.** "Lay the groundwork" has you plan how you will collaborate with an AI and which data you feel comfortable sharing. You leave understanding different approaches to collaboration, with rules for what you want to share.

**You want the AI to know your project already.** "Give AI the context and goals it needs" covers what an AI must know to be helpful and how to carry that context from one session to the next. The result is an AI familiar with your research, methods and goals, along with five experiments to try with it.

**You want work done without directing each step.** "Learn to work agentically" teaches you to hand over a whole workflow and to know whether you can trust what comes back. You finish with a tested skill that does part of your work your way, and an agent that reports weekly on your field.

**You suspect you are thinking too small.** "Find the edge of Claude's evolving capabilities" gives you a first-hand sense of how far AI can go today and a more ambitious version of one of your own ideas.

**A new model has come out and you cannot tell whether it matters.** "Set benchmarks for the progress that matters to you" leaves you with your own benchmark, a repeatable measurement that shows in minutes whether the new model is better at your work.